A chatbot that is both intelligent and aware of context can make customer support interactions better, and Claude can be used to build one. Developers who are planning such a chatbot have an in-depth production guide from Anthropic to follow. Among the Claude Platform use-case guides, it carries the name customer support agent and lives at https://platform.claude.com/docs/en/about-claude/use-case-guides/customer-support-chat.